**Is choosing a storage provider expected?**

Picking **Google Cloud Storage** from a provider choice is the normal step on Claude Platform when you connect a bucket for Enterprise Frontier Safeguards (EFS, beta). On Claude Models on Google Cloud (Anthropic managed), that choice shouldn't appear, and you should see a prefilled number for the project whose organization will use the bucket. If either detail differs there, you are in the wrong organization, so launch the Claude Console from that project and reopen the **Connect storage** dialog.